An investment analyst at a family office knows the client's brokerage accounts are in the family trust and assumes the private fund holdings are too. The estate-and-tax-brief skill in Anthropic's Claude for Financial Advisors plugin warns against that assumption: alternative investment positions are often held in a different entity or trust than the liquid book. The skill pulls their titling and beneficiary data separately, from the alts platform, for example CAIS or iCapital. Lining those positions up with custodian records can be awkward, because an alts position may carry no account number. The skill tells Claude to match such a position to a custodian account by two things: the same fund appearing in the custodian's positions, and the same owners. It then compares the titling that the two systems report.